**Template letter: to an end customer asking to keep EFS data in its own bucket**

Dear cloud team,

You asked whether the prompts and responses retained under Enterprise Frontier Safeguards (EFS) can go to storage you control. On Claude Models on Google Cloud (Google managed), where EFS is in beta, they can. You hold the encryption key and the Cloud Storage bucket, and we attach both to your user profile through the data controls API, itself a beta. We are requesting the complete steps from our Anthropic account team before anything else. Meanwhile, here is what you should prepare for.

**Ownership and approval.** You must prove that you own the Google Cloud project containing the key or bucket, and Anthropic must approve you. Until both are done, our attempt to set them returns a 400 error.

**Choice of project.** EFS buckets in a Google Cloud project can belong to only one organization, and the ones we set on your profile are counted as ours. Please check whether a different organization has had EFS buckets in your chosen project during the last 33 days. That organization could be another platform's or your own. If so, use a separate project.

**Safety Cases.** When automated review finds possible misuse in your traffic, the resulting Safety Case is placed in your bucket.

**Later changes.** If we replace, remove or turn off your key or bucket through the API, please do not disable it in Google Cloud. Anthropic still needs it for data that is already stored, so you, as its holder, must keep it working.

Regards,
Platform operations